An insurance company's engineering lead has a backlog item that nobody wants: untangling a claims system whose rewrite would cost a senior developer several weeks. When she trials new models, she normally gives them small tickets such as fixing a date format, and the results all look alike.

The rewrite is the better trial for Claude Fable 5. The model takes on problems that were too complex, too long-running or too ambiguous for prior models, and it is particularly effective at end-to-end jobs that occupy a person for hours, days or weeks. Claude Fable 5 handles the small tickets reliably too, but a test made only of simple workloads tends to undersell its range. The teams with the best outcomes point it at their hardest unsolved problems, so she should put the claims rewrite in the evaluation.